Before adding any tool to Claude, a choir director likes to know whether anyone has checked who is behind it. She has found a plugin that separates singing from accompaniment, but she has never heard of the company that makes it.

The plugin is Vocal Remover, made by MegaScenes, and its Claude marketplace listing shows a developer tier of "Verified." The listing explains the label in these words: "Verified plugins come from developers whose identity Anthropic has verified." For the director, this means that Anthropic has verified the identity of the developer behind Vocal Remover. The explanation concerns who the developer is. The tier appears on the plugin's page next to the line "Made by MegaScenes," along with a "Learn more" link about the label.